Pattern 58, "Quantifier direction on domain size", appears in verifier_patterns.md of the math-olympiad plugin in anthropics/claude-plugins-official. It applies when someone is about to claim that one statement is "strictly stronger" than another because its domain is smaller. Before that claim is made, the pattern requires checking whether the quantifier over the domain is ∀ (for all) or ∃ (there exists). The verifier runs it by saying the statement out loud with the quantifier made explicit.